**Reviewing hundreds of documents with Managed Agents**

A single agent that reviews hundreds of documents or cross-checks many sources one piece at a time can take a long while. Claude Managed Agents, in beta with the `managed-agents-2026-04-01` header, offers another route: the agent writes a program that runs many agents phase by phase, possibly at the same time, and merges their results. That program is called a workflow, its background execution on the server is a workflow run, and the capability is named dynamic workflows. During the run, the original agent is free to continue working or to end its turn. Amazon Bedrock lacks the required `multiagent_20261001` type.